**Our MCP server only speaks the new protocol. When an old client sends `initialize`, is a generic error good enough?**

You should say more than that. Model Context Protocol (MCP) revision `2026-07-28` recommends that a server supporting only modern versions (`2026-07-28` and later, which use per-request metadata) SHOULD name the protocol versions it supports in any error it returns to an `initialize` request. The recommendation covers every transport. Legacy clients, built for `2025-11-25` or earlier, have no fall-forward mechanism, so they cannot move up to a modern version on their own. Your error message may be the only diagnostic such a client can put in front of its user, and naming the supported versions tells that user what the mismatch is.